# Worked example: a sandboxes values file for GKE Autopilot

A team is installing self-hosted Claude Managed Agents, which is available on request through the Anthropic account team, on a Google Kubernetes Engine (GKE) Autopilot cluster. The `cma-server` Helm chart is already running release 1.2.3. Next comes `cma-sandboxes`, the chart that runs the dispatcher and gives each session its own sandbox pod. The team's agents need the whole internet and touch no sensitive data or untrusted content, so it writes this `cma-values.yaml`:

```yaml
platform: gke
release: 1.2.3
image:
  registry: us-docker.pkg.dev/my-project/cma
gke: {dns: cloudDns}
egress:
  mode: publicInternet
  clusterCIDRs:
    - 203.0.113.10/32
  cmaServer:
    pods:
      namespace: cma-server
      matchLabels:
        anthropic.com/role: server
    port: 8400
```

The `release` line is a copy of the one in `cma-server-values.yaml`. Both charts refuse `helm upgrade` when that line is missing.

Autopilot clusters use Cloud DNS for GKE, which calls for `gke: {dns: cloudDns}`. A cluster on NodeLocal DNSCache would have `gke: {dns: nodeLocalCache, kubeDnsUpstreamIP: <address>}` there, with the address printed by:

```bash
kubectl -n kube-system get svc kube-dns-upstream -o jsonpath='{.spec.clusterIP}'
```

Under `egress.clusterCIDRs`, the team lists the cluster's public API endpoint, shown here as `203.0.113.10/32`, so that sandboxes can't reach it. The chart already blocks `10.0.0.0/8`, `172.16.0.0/12`, `192.168.0.0/16`, and `100.64.0.0/10`. This cluster's pod, service, and node ranges all fall inside those four. Any range outside them would need its own entry in the list.

The `egress.cmaServer` block opens the path to the servers: pods in the namespace `cma-server` labeled `anthropic.com/role: server`, on port 8400.

From the top directory of the extracted release archive, the team installs the chart:

```bash
helm install cma kubernetes/chart --namespace cma -f cma-values.yaml --wait
```